Autosheet, a plugin in the Claude marketplace that lets Claude run a specialized spreadsheet agent in Google Sheets, provides six tools. Four of them have "agent" in their names, one refers to the account, and one refers to copying a tab between spreadsheets. Each name begins with the prefix `autosheet_`:

```
autosheet_start_agent_google_sheets_spreadsheet
autosheet_follow_up_agent
autosheet_get_agent
autosheet_stop_agent
autosheet_get_account
autosheet_copy_tab_from_one_spreadsheet_to_another
```